The ad-manager skill's Change Playbook in Anthropic's small-business plugin requires three checks before any ad is published, every time. First, the destination link works and goes where the ad promises. Second, every claim in the copy is true, including prices, guarantees, response times and licenses, because the owner is legally responsible for what the ad says. Third, the copy contains no claim the owner did not make: a guarantee, discount or credential is never invented to strengthen it.